**Giving a Claude Agent SDK agent its instructions**

To change the instructions that an agent works under, a Claude Agent SDK developer modifies its system prompt through the session's options. This is one optional field among many, set alongside others such as `model` and `cwd`. Python programs assign it as `system_prompt` when they construct `ClaudeAgentOptions`, and TypeScript programs use the key `systemPrompt` in their `Options` object.